**I like to check a plugin's tool surface before enabling it. Which tools does Autosheet give Claude?**

The Autosheet plugin, Talarian's agent for Google Sheets work, provides six tools:

```
autosheet_start_agent_google_sheets_spreadsheet
autosheet_follow_up_agent
autosheet_get_agent
autosheet_stop_agent
autosheet_get_account
autosheet_copy_tab_from_one_spreadsheet_to_another
```

Every name begins with the `autosheet_` prefix. Four of the names refer to the agent that Autosheet launches on a spreadsheet, with the verbs start, follow up, get and stop. Of the other two, one name refers to getting the account and the other to copying a tab from one spreadsheet to another. In normal use you give Claude a plain-language prompt and a Google Sheets URL or ID.